Priya maintains an internal diagnostics screen for a Node.js service that calls Claude through Google Vertex. She wants the screen to show which SDK release is installed, and so far she has kept the number in a hand-edited constant that drifts out of date after upgrades. She would rather import the package's own `package.json`, the manifest file that describes a JavaScript package.

The Vertex SDK in Anthropic's TypeScript SDK repository (`anthropics/anthropic-sdk-typescript`, under `packages/vertex-sdk`) gained this ability in version 1.2.0. That release, dated 2026-12-09, added support for importing `package.json` from each package. Priya's project is pinned to 1.1.0 from 2026-10-22, which came before the change. She upgrades to 1.2.0, imports the manifest from the package and deletes her constant.